Marcus leads infrastructure at an online retailer and has put nearly all his effort into keeping intruders out. His manager asks what happens on the day someone gets in anyway, and he has no good reply.

The Zero Trust principle "assume breach" addresses that day. In Anthropic's guide on Zero Trust for AI agents, it means designing systems while expecting that compromise will occur. Rather than focusing on preventing intrusion, the designer limits the damage an attacker can cause.

The guide names three ways to do it: segment by identity, implement fine-grained access controls, and ensure that compromising one system doesn't grant access to others. Marcus can review his architecture against each of these, asking for example whether an attacker who takes over one server would gain access to the rest.